# Code review: a proposed update to an EFS storage stack

A customer of a company that offers Claude to its own customers holds an S3 bucket for Enterprise Frontier Safeguards (EFS). The CloudFormation stack passed **Test setup** long ago with `ReviewExpiryDays` at its default. An engineer proposes this update:

```bash
aws cloudformation deploy --stack-name efs-storage \
  --region us-east-1 --template-file <file> \
  --capabilities CAPABILITY_NAMED_IAM \
  --parameter-overrides OrganizationId=... BucketName=... RoleDigest=... \
  UserProfileId= ReviewExpiryDays=30
```

**Stack name.** The template works only in a stack named `anthropic-storage-<RoleDigest value>`, where `RoleDigest` is the 20-character value that distinguishes the stack's roles. Under `efs-storage` the run ends in an `Fn::Select` error with nothing changed. Use the same correct digest in the name and in the parameter. Replacing a mistaken digest by deleting the stack and its unused bucket is a remedy for the period before **Test setup** passes.

**`UserProfileId=` left blank.** Restore the customer's `uprof_` value. It restricts the roles to calls that Anthropic makes for this one customer, whereas an empty value admits calls for the company's whole organization, possibly including other customers. It is also one of three parameters, with `BucketName` and `OrganizationId`, whose change on an established stack ends Anthropic's access to the bucket.

**`ReviewExpiryDays=30`.** The number is inside the allowed 1 to 9999, but it is a large drop from the default of 2555. The new value reaches cases, summaries, notices and responses already in the bucket, so older ones can expire and earlier versions can vanish. Confirm too that 30 exceeds the time to respond to a case by at least 8 days, because a file expires even while its review is unfinished.

**Method.** Rerunning the deploy command with `--parameter-overrides` is the right way to update. Editing a default in the file would not do it: an omitted parameter retains the value it already had.